**Giving Claude task instructions that load in chat, Cowork, and Claude Code**

A plugin author who wants Claude to follow set steps for a task, in all three of chat, Cowork, and Claude Code, writes the steps in Markdown under a frontmatter block:

```markdown
---
name: file-expense
description: File an expense report. Use when the user mentions a receipt, reimbursement, or expense, or asks to submit spending for approval.
---
```

The file is saved as `SKILL.md` in a dedicated folder inside the Claude plugin's `skills/` directory. Because the folder name has to match `name`, this one is called `file-expense`. A component built this way is a plugin skill.